If you rename an MCP (Model Context Protocol) server in a Claude Managed Agents (beta) agent definition, a second spot needs the same edit. The agent's `tools` array refers to the server by its declared `name` and not by its URL, so the reference has to repeat that name. The field holding the reference is `mcp_server_name`, on the `mcp_toolset` entry. In TypeScript:

```typescript
const agent = await client.beta.agents.create({
  name: "MCP Agent",
  model: "claude-opus-5-6",
  mcp_servers: [
    { type: "url", name: "my-tools", url: "https://my-mcp-server.example.com/sse" },
  ],
  tools: [{ type: "mcp_toolset", mcp_server_name: "my-tools" }], // repeats the name above
});
```